**From sales history to a content brief: the retail boutique example**

Anthropic's Small Business plugin, published in the GitHub repository anthropics/knowledge-work-plugins, contains a skill called content-strategy. Among its reference files is a worked example, `small-business/skills/content-strategy/reference/examples/retail-boutique-example.md`, built around a sample vintage clothing boutique. The owner asks, "What should I push this month?", and the skill answers with a content brief, a written plan for what to promote that is derived from the shop's sales history.

Three inputs feed the example. The first is sales data from QuickBooks, covering 18 months in the sample. The second is the metric that matters to the owner, which here is revenue. The third is the owner's own account of seasonality: "We peak April–May and November–December. Dead in July–August."

Before recommending anything, the example condenses the data into a summary. Total revenue comes first, at USD 67,500 for the 18 months. Product categories follow, ranked by revenue and by share of revenue: vintage leather jackets at USD 18,200 (27%), 90s band tees at USD 12,400 (18%) and high-waisted denim at USD 9,800 (14%), with vintage hats listed as the slowest at USD 2,100 (3%). The summary then records month-over-month trends. Band tees have grown 12% month-over-month for 3 months, while vintage accessories are declining 8% month-over-month.

The brief itself opens with an Executive Summary and continues through five more parts: "Push hard (next 30 days)", "Hold steady", "Reposition / pause", "Seasonal opportunity" and "Recommended offers". A "Next steps" section ends the example.